Some work crosses several tools, runs on for a while, and finishes in something concrete, a real artifact rather than just a reply. Tasks of that shape have many steps, and Claude can take on the full span from beginning to end. The Claude desktop app's mode designed for this longer-running, multi-step work is Claude Cowork.